The sole lawyer at a small nonprofit has no budget for a commercial regulatory news service and doubts that an automated watcher can be useful without one.

Reg Monitor, the Managed Agent template in Anthropic's claude-for-legal repository, does not require a subscription. Its `feed-reader` worker, which fetches regulatory content, targets the Federal Register by default. That is a free public API and needs no MCP. According to the README, "If you only have free sources, the Federal Register API alone is workable."

Should the nonprofit later subscribe to a paid regulatory feed or want direct agency RSS, two changes are needed. The endpoints go on the feed-reader's web_fetch allowlist, and the orchestrator's scan plan is adjusted to include them. Pointing `feed-reader` at the right sources is one of the adaptations to make before trusting the output.